**`AsyncAnthropic(max_retries=10).beta.sessions` in the Managed Agents tool loop (Python)**

`AsyncAnthropic(max_retries=10).beta.sessions` is the handle through which the Python reference custom tool loop for Claude Managed Agents talks to a session. That loop, an asyncio client that answers an agent's tool calls, uses four methods of this beta namespace: `events.send` posts events, `events.stream` follows live ones, `events.list` reads history, and `retrieve` reports the session's status. It requires Python 3.11 or later and `anthropic` 2.19.0 or later.

```python
from anthropic import APIError, AsyncAnthropic

sessions = AsyncAnthropic(max_retries=10).beta.sessions
```